A small team builds a sales-call product on Claude Platform. Its engineers' experiments and internal tools all live in one place, and the plan is to run paying customers' traffic there too once enterprise safeguards are added. Someone also asks whether the product's two features must be split from each other.

When offering Enterprise Frontier Safeguards (EFS), the required split is between internal use and end customers, meaning the company's own customers. Serve all end customers from an external organization, and keep it separate from the organization used internally.

The features don't need an organization each. Promptable and non-promptable offerings, the two classifications under EFS, can share the external organization. Two organizations are enough for this team: the internal one and one external one. On Claude Models on Google Cloud (Google managed) a separate project is used instead, and on Amazon Bedrock a separate account.